`budget-impact`, a slash command in the chief of staff agent of the anthropics/claude-cookbooks Claude Agent SDK recipes, asks for a comprehensive analysis of a decision in six numbered parts:

```
1. Total cost (one-time and recurring)
2. Impact on monthly burn rate
3. Change in runway (months)
4. ROI analysis if applicable
5. Alternative options to consider
6. Risk factors
```

Only the ROI item carries a condition: it is requested "if applicable".